An analyst called Ingrid exports a sales dashboard built in Claude and compares the file with what colleagues describe seeing. Things individual people kept private to themselves are missing, and she suspects a broken download.

Those gaps are by design. For a Claude Data dashboard (`claude_dashboards`) or a Claude Motion film (`claude_motion`), the ZIP archive from the Compliance API's Download Code Artifact Content endpoint (`multi_file_format=zip`) stores the content in `files/_data.jsonl`. That file leaves out each person's private content, the saved results of other organizations, and any collection that the app doesn't export.

A truncated file looks different. When records may be missing because the file was cut short, it is named `files/_data.partial.jsonl` and its final `end` line has `whole` set to `false`. Ingrid can check those two signs to rule out truncation.